During long refactoring sessions, a data engineer named Mei wonders how large a Claude Code conversation gets before it is compacted automatically, and where she can adjust that size.

The feature is auto-compact. Claude Code 2.1.334 changed its per-model auto setting to near 400K on most current 1M models, meaning models with 1M context. The change also covered headless `-p` runs and SDK runs. At release it was still rolling out, though it was already on for anyone using a third-party provider or running with telemetry off. Mei's result at that time therefore depended on her setup.

She has two places to look. The `/autocompact` command sets the size. The same release added an Auto-compact window row to `/config`, where she can see and change the size that `/autocompact` sets.